**Our risk committee keeps asking for audit trails on Claude usage and a ranked list of the riskiest AI resources. Is there anything off the shelf?**

Yes, among the integrations built on the Claude Compliance API, which Claude Enterprise plans and Claude Platform customers can use. Airia fits the audit request: it provides policy enforcement, automated compliance reporting and continuous audit trails across Claude usage.

Alignmt AI fits the ranking request. It turns Compliance API activity into a risk-scored inventory of AI resources, surfacing autonomous automations, write-capable connectors and sensitive-data exposure. It keeps provenance on every fact and uses human attestation for what evidence can't resolve. On Claude Enterprise, only the Primary Owner can enable the API these tools depend on.